An application that drafts product descriptions with Claude Opus 4.6, and whose team wants every draft marked as AI-generated, should send its Claude API requests with no `temperature`, no `top_p`, and no `top_k`. The same holds on Claude Sonnet 4.6, Claude Opus 4.5, Claude Sonnet 4.5, Claude Haiku 4.5, and Claude Opus 3, which is available on request. A non-default setting for any of these sampling parameters means the drafts might go unmarked. The mark that the team is preserving is Anthropic's text watermark.